**How an MCP server's tool listing is represented in the beta Messages API**

An MCP server's listing of a tool consists of three things: what the tool is called on that server, what input it takes, and a description. The Claude Platform's beta Messages API stores these in `name` (a string), `input_schema` (`map[unknown]`) and `description` (a string, and the only one of the three that is optional). The object holding these fields is `BetaMCPTool`, and `BetaMCPToolParam` is described in identical terms.

```
name: string
input_schema: map[unknown]
description: optional string
```